**The "Set the role's trust policy to accept these values" card**

In Claude Tag, the **Set the role's trust policy to accept these values** card appears when you click **Connect an AWS role** in **Cloud roles**. Copy its **Issuer**, **Audience** and **Subject prefix** rows. Two further rows are there: **Tenant ID for tokens**, which holds your organization ID, and **StringLike sub**, which is the Subject prefix plus `*` and is the value the trust policy's `StringLike` condition takes. Click **Cancel** once you have the values, because you connect the role only after creating it in AWS.